**Modules and `terraform get` with a local Anthropic provider build**

A Terraform configuration that uses modules needs `terraform get` before `plan` or `apply` when it runs against a locally built Anthropic Terraform provider. The command to leave out in this setup is `terraform init`; the contributing guide of anthropics/terraform-provider-anthropic says to skip it and go straight to `plan` or `apply`. These instructions apply when Terraform is pointed at the repository checkout through the `dev_overrides` block in `~/.terraformrc`.